`offline` and `can't receive cross-session messages` are two conditions that Claude Code can show beside a listed session, and they lead to different outcomes. A message to an other-machine session marked `offline` goes through, but it arrives only after that session's machine reconnects. A message to a cloud or other-machine session marked `can't receive cross-session messages` doesn't leave this machine, and the result under `SendMessage`, Claude's tool for messaging sessions, begins `Not sent`.